A Java developer who wants to reach the Claude API from application code, and who may need either synchronous or asynchronous calls, can get both from one library. In that library, each request object is put together step by step through chained builder methods and completed with a `build()` call. This library is the Anthropic Java SDK, published as the `anthropic-java` artifact in the `com.anthropic` group.